Mei, who runs a bike-rental company, picks the "Data analyst" example during her launch-your-agent interview in Claude Code and wonders how much of it will be redesigned for her business.

Very little, by rule. The examples bank of Anthropic's launch-your-agent skill, which lists Claude Managed Agents archetypes, has a personalization rule: "change only the name/company/product slots, one sentence of domain context, and the output format". The underlying config shape comes from the cookbook or doc that the archetype traces to.

For Mei, Claude would fill in her company and product names, add a single sentence explaining that the data concerns bike rentals, and set the output format she wants. The tools, resources and event flow are lifted from the data_analyst_agent cookbook rather than invented, which matches the bank's instruction to lift a cookbook's config shape when the founder's problem resembles it.